**Where a Plugin upload goes when no marketplace is named**

An upload that does not specify a marketplace lands in a default place: an organization-owned marketplace whose `source` is `manual`. That default is called the organization's library marketplace. Because it is created only when the first item is put in it, a Claude Enterprise organization that has never placed anything there will not find it in the response of `GET /v1/organizations/plugin_marketplaces` in the Claude API's Plugins API. After the first item arrives, it is listed.